Zero and nothing mean opposite things on a Claude Enterprise member's effective spend-limit row. A member who cannot use Claude beyond the plan's included usage shows `amount: "0"`; a member with no limit at all shows `amount: null`. The Python snippet below walks the Spend Limits API listing through the SDK's `beta` namespace, keeps rows whose scope type is `user`, and labels the null case with the expression `effective_limit.amount or "unlimited"`.

```python
import anthropic

client = anthropic.Anthropic()

for effective_limit in client.beta.organization.spend_limits.effective.list(limit=20):
    scope = effective_limit.scope
    if scope.type == "user":
        print(scope.user_id, effective_limit.amount or "unlimited")
```